Imagine an agent built on the Claude API that handles almost every eval case well but deletes data in one of them. An average over all cases would look healthy, since the easy cases dilute that single event. For rare, high-stakes behaviour of this kind, including any irreversible action, fail-on-any or worst-case scoring gives the truer picture. The mean keeps its place when the goal is to know typical-case quality. The rule behind both choices is that aggregation matches the question.